After changing her server, an engineer named Oyelaran has several rounds of test results. She wants to know what Claude can do with the runs themselves, including comparing results and stopping a run she started by mistake.

In the MCPJam connector for Claude, the tools named for evaluation runs include these four:

```
compare_eval_run
backtest_eval_run
backtest_eval_run_judge
cancel_eval_run
```

The names `compare_eval_run` and `cancel_eval_run` match her two needs, and the two backtest tools sit beside them in the connector's list. They belong to a connector that lets Claude launch evaluation runs against MCP servers and investigate failures through results and traces. Oyelaran should keep in mind that evaluation runs consume her organization's MCPJam credits or configured provider keys.